Someone has asked a question in an app built on the Claude API and is watching for the reply, so the limit that fits is counted in seconds. Two mechanisms count them. Showing the model how much time has elapsed gives it a signal to work against, though no one enforces that count. Ending the task from the application's code, outside the model's view, gives a stop, and that stop is the task timeout.